**Is there a special procedure for upgrading the Zoom Probe SDK, or does the Zoom plugin for Claude treat it like any other SDK?**

It follows the common procedure. The partner-built Zoom plugin, kept in Anthropic's knowledge-work-plugins GitHub repository, includes a reference titled "Probe SDK Versioning and Compatibility", and its upgrade strategy is a single instruction: "Use the standard upgrade workflow". That workflow is documented in the plugin's `general/references/sdk-upgrade-workflow.md` file, which sits under the `skills/` directory. The Probe SDK reference adds its own material on top of that: a list of compatibility risks and a safe upgrade checklist specific to the `@zoom/probesdk` package.